A contractor testing a locked-down laptop asks what happens if Claude Code cannot read the company's policy at all. Do the protections switch off?

They stay on. Claude Code's sec-default mod, the security default for organizations, decides from two inputs. It learns where a subject came from through the event's pinned `e.provider`, and it reads policy with:

```ts
$.settings.read({ source: "policy" })
```

One such read serves a burst of tool calls. Both inputs fail closed, which means an unreadable policy counts as a policy in force. To check the logic himself, the contractor can open `mods/sec-default` in the anthropics/claude-code repository: `hooks/register.ts` is the module, and `hooks/policy/` holds the code that reads the managed settings the mod decides by.